### Why would old reasoning break a request?

*Reviewing a teammate's Claude API code. After a threshold compaction summary it keeps the last few turns but deletes their thinking blocks. Is that paranoia?*

It's a real precaution. Threshold compaction (beta, `compact-2026-01-12` header) swaps older context for a summary held in a `compaction` block. Any `thinking` or `redacted_thinking` block in a kept turn was written by Claude while the full history was still in front of it. On models with preserved thinking, such blocks go through a prefix check, and they fail it once a summary has replaced that history. A failed check can cause a 400 error. Text and tool blocks in those turns can go back unchanged, so your teammate is removing exactly the risky part.